After moving a spreadsheet assistant from Claude Haiku 4.5 to Claude Sonnet 4.6, a developer sees long sessions fill up with reasoning from cell lookups that finished many messages ago. Her code has always resent the full history.

The two models treat that history differently. Once a tool use cycle has finished and a new `user` turn is added, the cycle's thinking block, which holds Claude's reasoning, is no longer required in context. On models that strip previous thinking blocks, such as Claude Haiku 4.5, the Claude API removes it automatically when it is passed back. On models that keep them, such as Claude Sonnet 4.6, the block remains and counts like any other input tokens.

To reclaim that space on Claude Sonnet 4.6, she can use thinking block clearing, a context editing strategy that manages thinking blocks from earlier turns and overrides the model's default.